The Anthropic Privacy Center article titled "Anthropic Interviewer sessions completed after March 23, 2026" explains how Anthropic collects and uses responses given in Anthropic Interviewer, the research survey tool on Claude Free, Pro and Max. Its coverage includes March 23, 2026 itself and every later date. Sessions completed in December 2025 fall outside it and are described in a different Privacy Center article.